**Decision guide: whether to replay Ivan Nardini's Code w/ Claude session**

Anthropic offers recordings from Code w/ Claude 2026 San Francisco, its developer conference. One of them is "Building with Claude on Google Cloud." The considerations below, drawn from how the session was billed, help a developer decide whether it fits their interests.

*If you work with Google Cloud.* The speaker, Ivan Nardini, came from Google Cloud, and the app planned for his session was to be built with Claude and Google Cloud together.

*If you are interested in subagents, MCP servers or custom skills.* The session description named all three as part of the build, to be used alongside Claude and Google Cloud.

*If you prefer a demonstration format.* Anthropic's listing presented the session as a live build that would start from zero and end with a deployed application. The application was a feedback app, and its billed scope covered five roles and the full software lifecycle.

*If your time is limited.* The build was billed as taking thirty minutes. On May 6, 2026, the session's slot in San Francisco began at 04:05PM and ended at 04:35PM.

*If you wanted to try the result.* The listing told attendees, "You can test the finished app at the end of the session." That offer was tied to the end of the May 6, 2026 session.